**A colleague told me every Grain tool in Claude is for looking up meeting records, with nothing for email or calendars. True?**

Your colleague is mistaken. The tool list on Grain's Claude marketplace page includes `suggest_calendar_event` and `suggest_email_draft`, whose names refer to suggesting a calendar event and an email draft. The list also has two tools outside the meeting lookups, `myself` and `list_workspace_users`. Grain captures and transcribes meetings, and many of its tools for Claude do list, fetch or search meeting material, but these four sit alongside them in the same list.